**Cloudflare Workers as a host for a remote MCP server**

Cloudflare Workers is the "fastest path" for deploying a remote MCP server, in the words of the `build-mcp-server` skill in Anthropic's `mcp-server-dev` plugin. The skill's remote HTTP scaffold reference says that it takes two commands to go from zero to a live `https://` URL on the free tier. This route does not use the skill's Express scaffold; it relies on a Workers-native scaffold, and the details are in `deploy-cloudflare-workers.md`.